Rosa, a help desk administrator at a design agency, has tried the usual installation and login fixes for a colleague's Claude Code setup, and it still does not work. She is about to write to support and has begun typing up details of the machine by hand.

Claude Code can produce a diagnostic report for her. The command is:

```bash
claude doctor
```

It prints the report, which Rosa can attach to the support ticket.

Where she runs it matters. `claude doctor` should be run from the normal shell, meaning the regular terminal prompt, and not from inside a Claude session. If her colleague currently has a Claude session open, Rosa goes to an ordinary shell prompt on that machine, runs the command there, and includes its output with the ticket.